A sync job at a sports-apparel brand saves its place between runs while reading employees' asks for more Claude budget. After a developer added declined asks to the filter, the next run resumed from the saved position and failed with a 400.

The Spend Limits API for Claude Enterprise paginates `GET /v1/organizations/spend_limit_increase_requests` and `GET /v1/organizations/spend_limits/effective` with an opaque cursor. A response returns up to `limit` rows plus `next_page`. The client passes that value unchanged as the `page` parameter and repeats until `next_page` is `null`.

Cursors are bound to the filters that issued them. Changing `user_ids[]`, `period[]`, `status[]` or `actor_ids[]` while passing an old cursor returns a 400 with "cursor does not match current query parameters". The job changed `status[]`, so it must discard the saved cursor and start a new sequence from the first page.